The Anthropic SDK's refusal-fallback middleware resends a request to a fallback model after Claude declines it with `stop_reason: "refusal"` on `client.beta.messages` (Python spelling). That second request passes through only the middleware registered after the refusal-fallback middleware. Any middleware registered before it doesn't run on the second request. For example, with logging registered first, refusal fallback second and timing third, the resend goes through timing but not through logging.